The `k12-lesson-differentiation` skill, which adapts an existing lesson into tiered versions and is published in Anthropic's `anthropics/k12-teacher-skills` repository, has an accessibility rule covering the spaces where students respond. Every write-in space is labeled with what goes in it. Anything drawn rather than written, such as a number line, states its task in words. Both requirements are part of the skill's output contract, which Claude loads before making any document.